**Users tell me the bot sometimes ignores them for ages after Claude says "the tests are running" and finishes its turn. I extended the sample Python async tool loop to take more messages. What did I miss?**

Probably the second place where the loop waits. The sample for async tools on the Claude Messages API has two:

1. A hold. Claude calls only the `wait` tool while a call is running, and the loop leaves that call unanswered until a running call finishes or the time limit passes.
2. The wait after Claude ends its turn with a call still running, which lasts up to 30 minutes.

A loop that accepts further user messages should stop waiting in both places when one arrives. Your symptom fits the second.